To learn where stolen credentials actually end up, an investigator can engage with the malicious login page itself. The AI cybersecurity platform Outtake has an agent able to do this directly, and that agent can also read code, write code, and run it during an investigation. Anthropic's July 2026 article "How Outtake built a cyber investigator on Claude" attributes these capabilities to the Recon Agent.